Two keys keep breaking a hash comparison at a car-sharing startup. The developer's code sorts and hashes everything in each record of Anthropic's access, including a workspace UUID and a position number.

Those keys do not belong in the hash. The Access Transparency transparency log (beta, Compliance API) commits each event as a leaf built from a fixed, versioned set of fields. Anything the Activity Feed serves outside that set is ignored when the leaf is rebuilt. Two such fields are `workspace_uuid` and `transparency_log_leaf_index`, the integer that points to the event's leaf. An allowlist handles this in Python:

```python
REQUIRED = ["id", "type", "created_at", "accessed_at", "organization_id",
            "organization_uuid", "workspace_id", "accessor_department",
            "reason_code", "actor", "resource_details"]
leaf = {key: event.get(key) for key in REQUIRED}
```

The nested `actor` and `resource_details` objects still need their own fixed keys, and version `0x02` adds `user_profile_id` when it is served as a string.